On his last day at a sign-making company, the claude.ai Owner mentions that he generated both secrets for the link to the private job-ticket server. A colleague assumes they stop working once he is gone.

They don't. The link is an MCP tunnel in Claude Enterprise, connecting a private Model Context Protocol (MCP) server to claude.ai, and its tokens remain valid after the person who created or deployed them leaves.

Each token type gets its own treatment. The connect token, which `tunnel-client` uses to open outbound connections to Anthropic, should be replaced if the departing person handled it. The setup token, which the `setup` component uses to add a certificate authority (CA) to the tunnel, should be revoked by an Owner (a member with the Owner or Primary Owner role). After the revocation, the team checks the tunnel's CAs.